**Daily use doesn't keep a sandbox's contents longer**

A team that works with the same Claude Managed Agents (beta) session every day still has a fixed deadline for its sandbox state: 30 days after the sandbox was created, regardless of activity. Inside that window, installed packages, agent-written files and the rest of the filesystem carry over from one interaction to the next. They persist because the platform takes a sandbox checkpoint when the session becomes idle.